Before a holiday break, a recipe app's developer rotates the signing secret for agent notifications but forgets to update the server. Every delivery now fails verification and gets a `400`. On returning, the developer finds the endpoint switched off and wonders how many failures were too many.

No count was involved. A Claude Managed Agents webhook endpoint that fails continuously for a sustained period is disabled with `disabled_reason` set to `auto-disabled after sustained delivery failures`. The trigger is duration, not a number of deliveries, and a single `2xx` response resets the window. One flaky event therefore cannot disable an endpoint; here, nothing succeeded for the whole break.

The fix is to put the new `whsec_` secret in `ANTHROPIC_WEBHOOK_SIGNING_KEY`, which `client.beta.webhooks.unwrap()` reads, and re-enable the endpoint from the Console. Events from the disabled period are not replayed.